Editing a reevaluation that already exists in TRES Finance calls for five values, all of them required: the `reevaluationId`, a Decimal `unitPrice`, a DateTime `timestamp`, the `assetClassId` and the `currency`. The response field is `status`. The tres-cost-basis skill of the TRES Finance plugin for Claude Code makes this edit with the GraphQL mutation `updateReevaluation`.

```graphql
updateReevaluation(
  reevaluationId: $reevaluationId,
  unitPrice: $unitPrice,
  timestamp: $timestamp,
  assetClassId: $assetClassId,
  currency: $currency
) {
  status
}
```